**Q: Our shop-floor system's vendor doesn't offer an MCP. How does Claude for Manufacturing get at it?**

A: It uses the custom-connector skill, which exists to get the Claude for Manufacturing plugin talking to a manufacturing system that has no vendor MCP (Model Context Protocol) connection. The skill works down a seven-tier access ladder, a ranked list of ways to reach a system, and it takes the tiers in order. The first four tiers are:

1. Vendor MCP
2. Community MCP
3. A scoped API wrapper
4. A read-only database view

Because the order is fixed, a community MCP comes before a scoped API wrapper, and the wrapper comes before the read-only database view.